**Host preparation for self-hosted memory stores**

Host preparation for memory stores in self-hosted Claude Managed Agents has three parts. The machine must be POSIX (Linux or macOS only), ideally with a case-sensitive filesystem. The parent directory `/mnt/memory` must exist and belong to the worker's user before the worker starts:

```bash
sudo mkdir -p /mnt/memory && sudo chown "$USER" /mnt/memory
```

Finally, the per-store subdirectories are left uncreated: `EnvironmentWorker` (Python, TypeScript or Go SDK) refuses a work item when anything exists at a store's path. Self-hosted memory stores aren't available on Claude Platform on AWS or Claude Models on Google Cloud (Anthropic managed).